**New to this: every package in our monorepo follows the same PR conventions. Do I have to copy that skill into each package folder for Claude Code?**

One copy is enough. Put a skill that many directories share in the `.claude/skills/` directory at the repository root. PR conventions and a deploy checklist are typical cases. Root skills load in Claude Code whichever directory you start from, because a session launched in a subdirectory such as `packages/api/` also includes skills from every parent up to the root.

Keep the package-level directories, like `packages/api/.claude/skills/`, for procedures that belong to one area, such as that package's testing patterns. If a shared skill needs its own version history or has to work in several repositories, package it as a plugin instead.